**A Claude Code update for IT and admins on Team, Enterprise, and API accounts**

Team, Enterprise, and API are the three account types named on an Anthropic changelog entry aimed at IT and admins. The update concerns control over which models developers see in Claude Code and which prices are reported to them. Those controls are the `modelPicker` and `modelPricing` settings, and the entry that describes them is headed "Organizations can curate Claude Code's model list and show contracted prices."